**Q: If I explicitly approve it, will a Claude for Manufacturing skill write to NetSuite or Infor M3?**

Approval alone does not allow that. The plugin's write guard, stated in `approval-gates.md`, says no skill writes to NetSuite, Infor M3, SharePoint, Outlook, Teams, Slack or Fusion, approval or not. A write is allowed only through a write path that a `custom-connector` engagement explicitly granted. For Infor M3, the guard means no call outside the read table in `erp-connectors.md`. Fusion has one narrow exception for creating new documents, which the file says is not a write to a record.